**The plain-text warning in the Anthropic Terraform provider's examples README**

The README of the `examples` directory in anthropics/terraform-provider-anthropic carries a warning right after its instructions for running an example: "State and saved plans contain your configuration in plain text." It then refers readers to guidance titled "Keep state and plans safe". The warning names two things, Terraform state and saved plans, and says that both hold the user's configuration as plain text.